**We run a huge monorepo and I doubt coding agents can cope with it. Did Spotify have the same concern?**

Niklas Gustavsson, Spotify's Chief Architect and VP of Engineering, did at first. In an Office Hours interview with Boris Cherny, he said he was originally a bit worried about agents in Spotify's monorepos, its very large shared repositories. Some prior tools had shown issues with things like indexing, and Spotify's backend is more than 20 million lines of code. Discussing Claude Code, without naming a model version, he said it turned out to work "amazingly well" there. He attached a condition: Spotify had to iterate on its CLAUDE.md files so that Claude understood the tooling the company uses.